**`inferenceVertexWorkforceAudience` and `inferenceVertexWorkforceUserProject`**

`inferenceVertexWorkforceAudience` holds the workforce-pool provider audience for Claude Desktop on 3P with Google Cloud's Agent Platform (formerly Vertex AI). Once it is set, sign-in uses your own identity provider (IdP) plus a token exchange at GCP STS instead of a Google identity. `inferenceVertexWorkforceUserProject` names the GCP project used for STS billing and quota; its default is the Vertex project ID from `inferenceVertexProjectId`. Both keys are strings available since Claude Desktop 1.10628.0.